**Troubleshooting entry: a tunneled MCP server does not respond after a Helm deployment**

*Applies to:* MCP tunnels on Claude Platform (research preview), installed on Kubernetes with the Anthropic Helm chart.

*Symptom:* The chart is installed, but an end-to-end check from Anthropic's side fails. That check can come from either place that accepts a tunneled upstream MCP server, meaning a server reached through the tunnel: a Messages API request or a Managed Agent session.

*Check the address first.* The URL follows the pattern `https://<route>.<your-tunnel-domain>/<path>`. Confirm that the route is one of the keys in `gateway.config.routes` and that the path matches what the upstream server serves. For Anthropic's sample MCP server the address is `https://echo.<your-tunnel-domain>/mcp`.

*Read the pod logs.* Look at both the `mcp-proxy` and `cloudflared` containers:

```bash
kubectl -n mcp-tunnel logs deploy/mcp-tunnel -c mcp-proxy
kubectl -n mcp-tunnel logs deploy/mcp-tunnel -c cloudflared
```

*Consult the troubleshooting guidance.* Anthropic's troubleshooting material for MCP tunnels deals with three kinds of fault: connectivity, TLS and routing. For the first kind, recall that the cluster needs outbound access to `api.anthropic.com` on 443 TCP and to the tunnel edge on 7844 TCP and UDP.

*Consider a recent token rotation.* In a manually provisioned deployment, one without programmatic access to the Tunnels API, clicking **Rotate token** in the Claude Console invalidates the current tunnel token at once. A pod that restarts with the old token cannot reconnect until the `mcp-tunnel-token` Secret is updated and the rollout completes. Credential rotation as a topic belongs to Anthropic's security guidance for MCP tunnels, alongside hardening and breach response.